Single agent, subagents and dynamic workflow each name a different structure in the Claude Agent SDK. A single agent is one agent working step by step. Subagents are workers that a lead agent spawns. A dynamic workflow is a script that the runtime executes: Claude writes it in JavaScript and passes it to the `Workflow` tool. The last of these requires Claude Code v2.1.154 or later, bundled with `claude-agent-sdk` 0.2.90 and newer.